**What does the KYC Screener agent in Anthropic's financial-services repo actually do? Does it approve customers by itself?**

It doesn't approve anyone. The KYC Screener (`kyc-screener`) is a managed-agent template in Anthropic's `anthropics/financial-services` GitHub repository, and it handles four jobs: it parses onboarding documents, runs the rules engine, screens for sanctions and PEP (politically exposed person) matches, and flags gaps. At the end of that work the agent recommends a risk rating. Its README marks this under "Not guaranteed": the rating is a recommendation, and the compliance officer is the one who decides. Treat what the agent produces as input to that officer's decision.